**I expected a `kind: agent` line in the example I was handed, but there isn't one. How does `ant apply` know what the file is?**

It infers the kind from the path. A file under `agents/` is read as a Claude API agent, so this complete example, saved as `agents/summarizer.md`, needs no such line:

```markdown
---
name: Summarizer
model: claude-opus-5-6
---

You are a helpful assistant that writes concise summaries.
```

The frontmatter (the block between the `---` lines) holds the agent's configuration, which here is its name and the model `claude-opus-5-6`. The prose below it becomes the agent's `system` prompt. Create the agent with `ant` CLI version 1.30.0 or later:

```bash
ant apply agents/summarizer.md
```

In an interactive terminal, the command prints a plan and waits for your approval.